**Amazon Bedrock (bedrock-runtime): enabling the compaction beta**

Amazon Bedrock (bedrock-runtime) exposes background compaction, in beta, by way of the InvokeModel API. Background compaction has Claude write a summary of a conversation while the conversation keeps going on its full history. The feature requires the `compact-2026-09-04` beta, and on this platform that value travels in the body of the request.